# Four mistaken assumptions about setting up CMEK with Google Cloud KMS

A customer-managed encryption key (CMEK) is a key in your own cloud account that Claude uses to protect your data. These beliefs can send an administrator in the wrong direction.

**"Labeling an existing key will erase my other labels."** The command for adding Anthropic's organization label keeps them. Replace `<ORGANIZATION_UUID>` with your Anthropic organization ID in lowercase:

```bash
gcloud kms keys update <your-key-name> \
  --project=<your-project-id> \
  --location=<region> \
  --keyring=<your-keyring-name> \
  --update-labels=anthropic-org-<ORGANIZATION_UUID>=true
```

**"On Claude Platform, clicking Add finishes the testing."** A separate check follows. In the Claude Console's **Encryption keys** list, click **Verify** beside the new key. A pass shows **Connected**, and a failure shows **Connection failed**.

**"Every workspace shows the Encryption key setting right away."** An organization with legacy zero data retention (Legacy ZDR) has an extra step. After selecting the workspace on the Data retention page, the administrator selects **Standard data retention**, and **Encryption key** then appears. After **Save**, the administrator clicks **Accept** on the data retention terms. Attaching the key can't be undone.

**"On Claude Enterprise, a pause after Add means failure."** The check in claude.ai can run for up to 30 seconds. Wait for one of two messages. **Encryption key configured.** signals success, and you close it with **Done**. **The encryption key couldn't be added.** calls for finding the cause and retrying. A successful add is permanent and applies to the whole organization, and the key protects data written from that moment on.